In review, the things a team chose to leave out of a product matter as much as the things it chose to do. A product requirements document (PRD) should therefore state what is in scope and what is out. With Claude Cowork, the way to get both lists and keep the scope honest is to add "call out the goals and non-goals" to the prompt that requests the PRD.